**Q: Our app has users in the EU, and I'm new to this. Does Anthropic's product-legal plugin say whether the DSA is really being enforced?**

It does. The Product Legal Currency Watch in the claude-for-legal repository, last verified on 2026-05-10, describes enforcement of the EU's DSA (Digital Services Act) as ramping up. It cites three developments: the €120M fine against X in December 2025, the formal Snapchat investigation in March 2026, and the preliminary findings on TikTok and adult platforms in April 2026. Its conclusion for product counsel is conditional on audience: if a product serves EU users, DSA obligations are actively enforced. The entry appears under platform and intermediary liability.